A set of tasks that an AI agent needs more than once can be kept as a reusable task set, with variables substituted into it. The tools `template_create`, `template_list`, `template_apply` and `template_delete` manage such sets. They make up the templates feature of Saga — Project Tracker for AI Agents, a SQLite-backed plugin found in the Claude marketplace.